Yes for zero data retention, no for HIPAA: that pair of answers describes the Claude API beta capability that selectively clears old tool results and earlier thinking blocks as a conversation grows. The yes comes with a condition, since Covered Models are subject to restrictions under zero data retention. The no is stated simply as not eligible, with no further details attached. The capability in question is context editing, which requires the beta header `context-management-2025-06-27`.